Puzzled by a pass, a tester on a city-council transcript analyst running Claude Fable 5.1 knows that the opening messages differ between two late requests in a very long session. Still, the comparison reports `MATCH` and mentions starting partway through.

The explanation is a threshold compaction block, produced by the Claude API's own threshold compaction. Under preserved thinking, the API checks replayed `thinking` blocks against the messages before them, but the check on `messages` restarts at such a block. Messages before the last threshold compaction block are not compared. `prefix_diff.py`, the script that diffs consecutive captured requests, mirrors this and says in its output when it compared from one.

The restart applies to `messages`; edits after that last block still count. Client-side compaction is different: an application that rewrites earlier turns with its own summary is making an edit.